The Scenario Analysis Table is a template in the Market Researcher's competitive-analysis skill, part of Anthropic's anthropics/financial-services repository. Its three rows are Bull, Base and Bear. Each row lists a probability as a percentage, a valuation in billions of dollars, and key assumptions, which should be specific and quantified.

```
| Scenario | Probability | Valuation | Key Assumptions |
|---|---|---|---|
| Bull | XX% | $XXB | [Specific, quantified] |
| Base | XX% | $XXB | [Specific, quantified] |
| Bear | XX% | $XXB | [Specific, quantified] |
```